A tester named Priya runs one tool server against a chat app, a code editor and a web page. Its memory vanishes after each action in the first, lasts all day in the second and resets on refresh in the third.

This matches what Model Context Protocol (MCP) proposal SEP-2567 (created 2026-03-11, Final) reported about sessions, the implicit scope that servers stored state in. At that time ChatGPT created a fresh session for every individual tool call, and Claude.ai had done the same until shortly before. Most desktop and IDE clients created one at application launch and kept it for the process lifetime. Web clients typically created one per page load.

SEP-2567 removes sessions. Priya's team can have the server return an explicit ID from a creation tool, such as `basket_id` from `create_basket()`, and accept it on later calls, so state no longer depends on each client's session scope.